`claude_user_settings_updated` records a change to a member's personal settings in the Compliance API Activity Feed, and it comes in two forms. With a `null` `organization_id`, the entry belongs to the member's account: it is recorded only for members on a domain that the parent organization has verified, and only a key for the parent organization returns it. With an `organization_id` present, the entry belongs to that organization, and those account-level rules do not apply to it.